**Q: Can one `model` value in shared config serve all our services on Claude in Amazon Bedrock? I figured every SDK spells model names its own way.**

One value is enough. On the `bedrock-mantle` endpoint, the model is named by an ID string such as `anthropic.claude-opus-5-5`, and cURL, Python, TypeScript, C# and Go all send that identical string. Only the syntax around it varies:

- cURL JSON body: `"model": "anthropic.claude-opus-5-5"`
- Python: `model="anthropic.claude-opus-5-5"`
- TypeScript: `model: "anthropic.claude-opus-5-5"`
- C#: `Model = "anthropic.claude-opus-5-5"`
- Go: `Model: "anthropic.claude-opus-5-5"`

Keep the `anthropic.` prefix as part of the ID. Your AWS account also needs Amazon Bedrock model access enabled for whichever Claude model you name, and Amazon Bedrock sets the access criteria per model.